**With Managed Agents, does the tool runner still drive the loop in my process?**

*I've used the Messages API tool runner plenty, where the SDK owns the agentic loop. I assume the session version does the same thing?*

It doesn't; the work is split differently. With the Messages API, the tool runner handles the loop for you: the request/response cycle, conversation state and tool execution. With Claude Managed Agents, the session itself runs the agent loop. The session tool runner has a narrower job, which is running your tools when the session makes custom tool calls.

You'll find the session tool runner in the Python, TypeScript and Go SDKs. Managed Agents support is in beta for all models, on the Claude API and Claude Platform on AWS.